**Newbie admin here. I read that Manual mode sessions in Claude Desktop's Claude tab ask our model provider to review actions. Is that only the tasks someone is actively sitting in front of, or more than that?**

It's broader. In Claude Desktop 19.28495.1 or later on an LLM gateway, the provider review in **Manual** mode, in which the model provider behind the gateway returns a verdict on an action, applies to Claude tab sessions generally. Two cases are easy to overlook: the runs of a scheduled task, and a chat that has advanced file analysis turned on. Both send the review request through your gateway. Code sessions in **Manual** mode are the exception, since they don't request a review of shell commands.